# How to start an open source license review with `/ip-legal:oss-review`

These steps cover the opening of a review with the `oss-review` skill, part of the `ip-legal` plugin in Anthropic's claude-for-legal repository.

**1. Finish the practice profile.** The skill tells Claude to begin by loading `~/.claude/plugins/config/claude-for-legal/ip-legal/CLAUDE.md`. If that file still holds placeholders, Claude is to stop and ask you to run `/ip-legal:cold-start-interview` first. If the profile points at an uploaded OSS policy, Claude reads that too, and the policy is the source of truth for which licenses your team accepts, sends to review, or bans.

**2. Invoke the skill.** The argument can be a file path to a manifest or SBOM (software bill of materials), a package name, a repo path, or pasted text:

```
/ip-legal:oss-review ~/code/my-project/package.json
/ip-legal:oss-review ~/code/my-project/requirements.txt
/ip-legal:oss-review redis
/ip-legal:oss-review ~/code/my-project  # repo root — scan all manifests
```

The last form points at a repo root and scans every manifest in it.

**3. Settle the scope.** There are three possibilities: a dependency list (package.json, requirements.txt, go.mod, Gemfile, Cargo.toml, pom.xml, or an SBOM), a single library, or outbound code that your team is preparing to open-source. When you pass a path, Claude is told to infer the scope from the file. Otherwise it asks.

**4. State the deployment model.** Be ready to say whether the software is SaaS, a distributed binary, internal only, or embedded. The skill requires this answer before any obligations are classified, because an identical dependency list triggers different license obligations depending on how the code is deployed.